Dev is a student on a tight budget, adding a small reformatting helper to Anthropic's Agent SDK workshop (anthropics/agent-sdk-workshop). His instinct is to pick the most capable model for every helper just to be safe, though speed and cost both matter to him.

Each sub-agent, meaning each specialist the main agent delegates to, has a `model` field in its Python `AgentDefinition`. The workshop's advice is that this should usually be `"haiku"`, on the grounds that it is fast and cheap:

```python
model="haiku",
```

Sonnet or opus is reserved for a sub-agent whose job involves heavy reasoning. Reformatting text doesn't, so Dev stays with `"haiku"` and would only move up for a helper that has demanding reasoning to do.